Medical decisions should always be made in consultation with a physician, including when a person reviews Function lab results in Claude. Giving medical advice, a diagnosis, or a treatment recommendation falls outside what Claude is designed to do. Its purpose with the Function Health connector is to help users understand and take ownership of their healthcare journey.